A mobile team's backlog mixes one-line label fixes with requests that amount to new features. Their tech lead, Ingrid, spends Monday mornings sorting which is which, and small tickets still wait weeks for someone to pick them up.

Claude Tag, in public beta and currently available in Slack, picks up work beyond incidents. It makes Claude a channel member under its own identity, and Ingrid can hand work over in two ways: tag Claude on a ticket over MCP, or ask in the channel.

Claude triages the request by size. A small, well-bounded fix arrives as a PR through the review gate, so a person still reviews it. Anything larger is written up as `intent.md`, the structured planning document for Stage 1 (Plan) of the AI-native SDLC playbook. From there the larger request moves through the pipeline's stages, and the loop starts feeding itself.